`AudioRawData` is the raw audio interface of the Zoom Video SDK for Windows, as defined in the API reference bundled with the partner-built Zoom plugin in anthropics/knowledge-work-plugins. It has five methods. `GetBuffer()` returns a 16-bit PCM buffer and `GetBufferLen()` gives that buffer's length in bytes. `GetSampleRate()` reports the sample rate in Hz, `GetChannelNum()` reports the number of channels (1 for mono, 2 for stereo), and `GetTimeStamp()` returns a timestamp.

```cpp
class AudioRawData {
public:
    virtual char* GetBuffer() = 0;           // PCM 16-bit buffer
    virtual unsigned int GetBufferLen() = 0; // Buffer length in bytes
    virtual unsigned int GetSampleRate() = 0;// Sample rate (Hz)
    virtual unsigned int GetChannelNum() = 0;// Channels (1=mono, 2=stereo)
    virtual unsigned long long GetTimeStamp() = 0;
};
```